`org_taint_added` and `org_taint_removed` are activity types in the Compliance API feed at `GET /v1/compliance/activities`. A taint is a compliance marker on an organization, and one example is the marker that records the organization's HIPAA configuration. `org_taint_added` means such a marker was added to an organization, and `org_taint_removed` means one was removed from it.